**How many routes are there to a ZDR-eligible web tool setup, and what's the catch?** Asking about web search and web fetch on the Claude API.

Two routes lead to Zero Data Retention (ZDR) eligibility. The first is a basic version: `web_search_20250305` or `web_fetch_20250910`. The second is a `_20260209` or later version with `"allowed_callers": ["direct"]` set on the tool. That setting turns off dynamic filtering, the internal code execution step that makes the newer versions ineligible by default.

The catch concerns web fetch. Even in a ZDR-eligible configuration, the publisher of a website might retain any parameters passed to the URL if Claude fetches content from that site.